`/mnt/workspace` is where the built-in tools of a Claude Managed Agents session on Amazon Bedrock (beta) start unless the create-session request says otherwise. Omitting the setting, passing null or passing an empty string all lead to that same folder. To start the tools somewhere else, give an absolute sandbox path of printable ASCII, no longer than 1024 characters and free of ".." segments, in the `working_directory` body parameter:

```json
"working_directory": "/mnt/workspace/build"
```